A desktop virtualization engineer at a manufacturer maintains Windows desktops that reset to a clean image when people log off. She wants Claude Desktop waiting for every developer and wants it to remember them from one day to the next.

Deploying Claude Desktop on Windows virtual desktops (VDI) has two parts. First comes the base image: with administrator rights, she runs the provisioning command, given in "Deploy Claude Desktop for Windows" at https://support.claude.com/en/articles/12622703-deploy-claude-desktop-for-windows, which adds the MSIX package to the image.

Second is user data. Her desktops are non-persistent, so she persists each user's Windows profile. Roaming profiles alone aren't enough, since they leave out `%LOCALAPPDATA%` by default, and the folders that Claude Desktop needs preserved sit under that path.